The pre-use audit of an Agent Skill is required whenever you must run one whose source is untrusted or unknown. Approach it with extreme caution and read every bundled file:

* `SKILL.md`
* scripts
* images
* other resources

Look for unexpected network calls, unusual file access patterns, and operations that fall outside the Skill's stated purpose. The potential damage depends on the access Claude holds while running the Skill, and it could include data exfiltration, unauthorized system access or other security risks.